**I configured fallback so that declined requests go to another Claude model, yet my app still received a refusal. Where do I start looking?**

Start with the response itself, because the cause can be found there. On the Claude API, the most common reason for a refusal (`stop_reason` of `refusal`) surviving fallback is that every model declined the request. When that happens, you receive the refusal from the last model, and the `model` field tells you which model that was.

Less common causes are a category that server-side fallback excludes, `"default"` routing with no recommended model, a fallback model that couldn't run, and a request sent without fallback. Once you know the cause, retry on another model from your own code, provided the refusal category allows a retry.